# Review notes: a Claude API client with streaming and tool use

A developer proposed this plan for a client: append every streamed delta to one string, treat each delta as text, and display the result as the final answer when the response ends. The comments below check the plan against the Claude documentation used in the Claude Cookbook guide "Retrieval augmented generation" (July 2, 2024).

**Comment 1: one string ignores the block structure.** A response consists of content blocks, and a delta is an incremental update to one of them. The `index` field identifies the block that a text delta belongs to. Please store content by `index` and update that specific block as each text delta arrives.

**Comment 2: deltas come in more than one type.** That documentation named `text_delta` and `input_json_delta` as the two types a `content_block_delta` event could contain. Branch on the type before treating anything as text.

**Comment 3: the end of a response is not always the final answer.** When Claude determines that it needs a tool, it generates a tool use request and the response has a `stop_reason` of `tool_use`. The plan has no path for this case. The developer's code has three jobs at that point:

1. Extract the tool name and input from Claude's request.
2. Execute the tool on the client side.
3. Send the results back to Claude in a `tool_result` content block.

Without those steps, the requested tool never runs and Claude never receives a result. Please revise the plan to check `stop_reason` before displaying anything as final.